`client.files.download(file_id).read` returns the contents of a file that Claude generated, through the Files API in the Anthropic Ruby SDK (1.64.0 or later, no beta header). `File.binwrite` then writes those contents to disk. The application's own code should choose the destination `path` and should not take it from the file's own name.

```ruby
path = "output/result.bin" # picked by the application
File.binwrite(path, client.files.download(file_id).read)
```

In this snippet, `file_id` identifies the generated file.